While debugging a large spreadsheet job, a data analyst's support contact finds that the logged result of one of Claude's actions stops mid-row. He suspects the logging pipeline dropped data.

The cutoff is by design. When Office agents send traces to a custom OpenTelemetry collector, which Claude Enterprise organizations and Amazon Bedrock, Google Vertex AI or gateway deployments can configure, each tool call produces an `agent.tool_execution` span. Its `tool.input` and `tool.output` attributes hold the serialized input and output of the call, each limited to the first 4000 characters. Both carry user-generated content, and the collector receives them without redaction or filtering.

To check whether an output was shortened, he reads `tool.output_chars`, the full output length in characters. A value above 4000 means `tool.output` shows only the beginning of the result.